# Worked example: three plugins in a gitlab.com marketplace

A platform group on a Team plan wants to distribute plugins through organization sync on claude.ai. Its marketplace project lives on gitlab.com under the top-level group `acme`, and an Owner has added a GitLab configuration for the host (GitLab configurations are in public beta).

**The marketplace project.** On Team and Enterprise plans, a marketplace repository on gitlab.com or github.com has to be private or internal. The project is private, so it qualifies.

**Plugin A: a private project under `acme`.** A private GitLab source is accepted when it is of type `url` or `git-subdir` and is on the same GitLab host as the marketplace repository. On gitlab.com it must also fall under the same top-level group or user namespace. This project is under `acme`, so a `url` or `git-subdir` source works.

**Plugin B: a private project under the group `acme-labs`.** The host matches, but the top-level group differs, so on gitlab.com it isn't an allowed private source.

**Fixing plugin B.** The plugin is named `deploy-tools`. The maintainer commits its folder to `plugins/deploy-tools` inside the marketplace repository and references it by relative path in `marketplace.json`:

```json
{
  "name": "deploy-tools",
  "source": "./plugins/deploy-tools"
}
```

**Plugin C: a new private plugin.** The maintainer starts it inside the marketplace repository and gives it a relative path too. That is the way to include private plugins. Organization sync packages each plugin during distribution, so members never need access to a separate source repository.